Fourteen mediocre posts and then three months of nothing is the pattern that almost every business owner arrives with, in the view of Anthropic's Small Business plugin. The plugin rates three good posts a week above that burst-and-silence habit. Its advice is therefore to settle on a posting frequency the owner can really keep up and to stick with it, and this guidance on cadence is part of the social-content-engine skill.